**Why an MCP host does not prefetch a server's skills**

A server may publish many skills with many files each. If every connecting host downloaded all of them, the server's load would grow with its catalog rather than with what is really used. To prevent that, connecting to a server, listing its skills and approving a skill must not trigger file downloads. A host waits until a skill is loaded to get its `SKILL.md`, and until a supporting file is read to get that file. This is the MUST NOT prefetch rule of SEP-2640, the Model Context Protocol Skills Extension proposal (created 2026-04-23, Final).